**Choosing the create method when betas are optional**

Some runs of an agent may enable Claude API beta features while others do not, and the Anthropic Python SDK has a different entry point for each case. One function can serve both by picking the method at the start and adding the `betas` argument only when it has a value. Ordinary requests use `client.messages.create`, and requests with betas use `client.beta.messages.create`.

```python
create = client.beta.messages.create if betas else client.messages.create
extra = {}
if betas:
    extra["betas"] = betas
r = create(model=model, max_tokens=4096, messages=messages, **extra)
```